Parent-organization activities include member sign-ins and group changes: in a Claude Enterprise tenant, these belong to the parent, which centralizes identity for the linked organizations beneath it. A linked Claude Console organization with Enterprise Frontier Safeguards has the Compliance API on for itself, but that does not cover the parent's events. As long as the parent's own Compliance API is off, sign-ins and group changes aren't recorded.